The classic ID of an upgraded claude.ai project is still accepted by the project tag endpoints, which are in beta, but its reach is limited. A tag set with that ID after the upgrade stays on the archived classic project and never gets to the upgraded project in the new projects experience. Since new work runs in the upgraded project, requests meant to tag that work must carry the upgraded project's ID.